At a publishing company, traffic to the Claude API passes through an internal gateway that expects labels for team and environment on each request. A developer's commands from the `ant` CLI carry neither label.

The `ANTHROPIC_CUSTOM_HEADERS` environment variable adds HTTP headers of her choosing to the CLI's API requests. Each header takes the form `Name: value` and occupies its own line. The variable needs the latest version of `ant`.

```bash
ANTHROPIC_CUSTOM_HEADERS="X-Team: docs
X-Environment: staging" ant models list
```

To confirm the result, she reruns the command with `--debug`, which prints the HTTP request and response to stderr and so shows which headers went out. Two conditions limit the variable: the CLI ignores it on Claude Models on Google Cloud (Anthropic managed), and `--profile` has its own rules for `Authorization` and `X-Api-Key` lines.